QuickDesign's auto-subtitling, run with `quickdesign video subtitle`, costs 1 credit per second of source video, which is 60 credits per minute. Every call has a minimum charge of 20 credits to cover infrastructure overhead. An 8 s video and a 15 s video therefore both cost 20 credits, while a 90 s video costs 90. The quickdesign skill in anthropics/claude-plugins-community gives the underlying fal.ai cost as $0.03 per minute of source video.